`message.content`, on a response from `client.messages.create` in the Anthropic Ruby SDK, is an array of polymorphic block objects such as TextBlock, ThinkingBlock and ToolUseBlock. Each block's `.type` is a Symbol, so the correct comparison is with `:text` and not the string `"text"`. Because `.text` raises `NoMethodError` on anything other than a TextBlock, check the type before reading it.

```ruby
message.content.each do |block|
  puts block.text if block.type == :text
end
```